Mei, an Owner at a construction company, has Slack channels named `site-a`, `site-b` and `site-planning`. She wants a bundle of access on the lettered channels only, and she plans many more name-based setups in the same workspace.

Claude Tag channel rules attach bundles by channel-name pattern. Patterns are lowercase, `*` matches any run of characters, and `?` matches exactly one character. The pattern `site-*` would catch all three channels, while `site-?` catches `site-a` and `site-b` and leaves out `site-planning`.

There is also a cap to plan around. Each scope, meaning a level where bundles apply such as the **Slack** page or one workspace, holds up to 50 channel rules. A rule with more than one bundle counts once for each bundle, so if Mei puts three bundles on `site-?`, she uses three of that scope's 50.